The `list` commands under `ant beta:memory-stores:memories` and `ant beta:memory-stores:memory-versions` are the debugging tools that the "Agents that remember" workshop uses on a Claude Managed Agents memory store. Together they list the files or entries that the agent wrote and the full edit history of those entries. The output shows what the agent chose to remember and how it organized that material. `$MEM` holds the store's ID.

```bash
ant beta:memory-stores:memories list --memory-store-id "$MEM"
ant beta:memory-stores:memory-versions list --memory-store-id "$MEM"
```